**Starting a run and collecting its results**

To retrieve what an agent produced, a founder uses the Files API to fetch files that the agent saved under `/mnt/session/outputs/`. To begin the work in the first place, the session receives an Outcome kickoff carrying a text rubric and an iteration limit of three, written `max_iterations: 3`. That kickoff is the `user.define_outcome` event of Claude Managed Agents, and both conventions are defaults in the launch-your-agent skill for Claude Code.